Rafael, a backend developer at an agency, has had a terminal session with the Claude Code command-line tool open since morning. His administrator messages him that a Config setting was changed ten minutes ago in Claude for Government, but Rafael sees the same behavior as before.

The timing explains it. The Claude Code command-line tool applies its Claude for Government settings at two moments: at startup and on an hourly poll. A session that is already running picks up settings on that poll, so a ten-minute-old change may not have arrived yet.

Rafael has two options. He can keep working and let the hourly poll apply the change, or he can exit the tool and start it again, since settings are applied at startup. His administrator doesn't need to push anything in either case.